**After interrupting, I wait for the result message and then look at the queue to see what's left. The answer keeps being off. Why?**

You're looking too late. The loop starts the next queued turn immediately after the interrupted turn's `SDKResultMessage`, so the queue has already changed by the time you inspect it.

Use the receipt that `interrupt()` resolves with in the TypeScript Agent SDK, available on Claude Code v2.1.205 or later. This `SDKControlInterruptResponse` is a snapshot taken at the moment the interrupt is processed, and on a clean interrupt it reaches you before that result message. Its `still_queued` array gives the UUIDs of the user messages that were pending when the interrupt arrived.